MCP servers need a manual review when a Claude Managed Agents (beta) agent runs in a self-hosted sandbox, because your firewall places no limit on the servers the agent declares. Include in that review any servers your application sets for a session. For the sandbox's own traffic, your firewall is the control. It has to supply the equivalent of what a cloud environment gets from `limited` networking with `allowed_hosts`, settings that apply to cloud environments.